**The same class name, a different object**

Kenji maintains a Ruby reporting tool that builds `Anthropic::Beta::BetaSkill` objects from a `skill_id`, `type` and `version` to point beta Messages requests at a Skill. After an upgrade, the class still exists but no longer describes what he expects.

Version 1.67.0 (2026-08-27) of the Anthropic Ruby SDK reassigned the name. The container skill reference in beta Messages, the class with `skill_id`, `type` and `version`, was renamed `Anthropic::Beta::BetaContainerSkill`. The name `Anthropic::Beta::BetaSkill` moved to the Skill object that `client.beta.skills.create`, `retrieve` and `list` return.

Kenji makes two edits. Where he references a Skill for a container, he writes `Anthropic::Beta::BetaContainerSkill`. Where his code names `SkillCreateResponse`, `SkillRetrieveResponse` or `SkillListResponse`, he writes `Anthropic::Beta::BetaSkill`, which replaced all three.